**Q: Am I right that Zapier for Sales can handle a one-off request in chat, and can also keep running for each new lead without me asking every time?**

Yes, both modes are described. The Claude marketplace listing for the Zapier for Sales plugin puts it this way: "Do it once from a chat or as an automation for every new lead or booked meeting." A rep can ask in a chat for a single task, such as texting one new lead. The same kind of task can instead be set up as an automation that runs for every new lead or every booked meeting. The plugin's new-lead-follow-up component repeats the point, saying it works "once or for every new lead."